**Three scenarios instead of one number**

A valuation should be shown as a range and never as a single point estimate. To build it, the analyst models the most likely outcome as a base case, takes an optimistic view of revenue growth and margins for a bull case, and applies conservative assumptions for a bear case. Together the three cases give low, central and high bands of value for the company. This rule and its base, bull and bear structure come from the valuation-methodologies reference of the initiating-coverage skill, in the equity-research plugin of Anthropic's anthropics/financial-services repository.